A solo developer is prototyping a crossword clue generator on her laptop. Her deployed app has a service account, but she wants to run tests as herself.

Claude Models on Google Cloud (Anthropic managed), the Anthropic-run Claude API reached through a Google Cloud project, requires the calling identity to hold `roles/claude.user` on the project. For local development, that identity can be her own Google account. She first checks which project gcloud is pointed at:

```bash
gcloud config get-value project
```

Then she grants the role, swapping in her project ID and her Google account's email address:

```bash
gcloud projects add-iam-policy-binding my-project-id \
  --member="user:you@example.com" \
  --role="roles/claude.user"
```

Running the grant takes permission to change the project's IAM policy. She also needs Application Default Credentials for the same account before making calls.